**Q: Is the Supermetrics MCP server exclusive to Claude?**

No. Supermetrics, which builds marketing data infrastructure, shipped its MCP server (the server whose tools an AI assistant calls to get Supermetrics data) across the major AI assistants. It did invest most heavily in Claude, though, because the experience there matched how marketers work, according to Anthropic's case study on the company. Two things stood out. Claude Cowork renders charts inline in the conversation, so a marketer can read a report instead of parsing raw numbers. Claude's connector marketplace was also far enough along that the Supermetrics team could build on it with confidence.